A tabletop-game studio generates campaign books, and a full draft runs near 250,000 tokens. Nobody needs the result instantly. The developer plans to use Claude Sonnet 5.6 and hopes to get each book as a single output.

Outputs of up to 300k tokens are available as a beta on the Message Batches API, while the 128K figure listed for Claude Sonnet 5.6 is its synchronous Messages API limit. The request must carry this beta header:

```
output-300k-2026-03-24
```

The model must also be one of these: Claude Opus 5.5, Claude Opus 5, Claude Sonnet 5.5, Claude Sonnet 5, Claude Haiku 5.5, Claude Opus 4.8, Claude Opus 4.7, Claude Opus 4.6 or Claude Sonnet 4.6.

Claude Sonnet 5.6 is absent from that list, as are Claude Opus 5.6, Claude Fable 5.2 and Claude Mythos 5.1. The studio would need a listed model, such as Claude Sonnet 5.5, plus batch submission and the header.